**Q: I declared the bash tool and expected output to come back like it does with code execution. Instead I got a tool call and nothing ran. Bug?**

That's by design. Anthropic's tools on the Claude API come in two kinds, and these two fall on opposite sides.

Server tools run on Anthropic's infrastructure: web search, web fetch, code execution, advisor, tool search and the MCP connector.

Client tools have a schema defined by Anthropic, but execution is handled by your application: memory, bash, text editor, computer use, browser use and wait.

So with `bash_20250124`, your code has to run the command and return the result. The two kinds are easy to confuse because both are declared in the same `tools` array of the request, alongside any tools you define yourself.